**Q: How does a vendor-ai-review run end?**

With a next-steps decision tree, a set of options for what to do after the review. The `vendor-ai-review` skill in Anthropic's claude-for-legal repository tells Claude to close with this tree, following the `## Outputs` part of the plugin's CLAUDE.md configuration. There are five default branches:

- draft the X
- escalate
- get more facts
- watch and wait
- something else

Claude customizes the options to fit what the review just produced, since the skill describes the defaults as "a starting point, not a lock-in." The choice among branches stays with the attorney: "The tree is the output; the lawyer picks."